**Q: `search_meetings` fails with a missing scope. Fix? And what if `get_meeting_assets` does the same?**

Add the scope that matches the failing tool. A scope is a permission on the Zoom access token, and the Zoom plugin's zoom-mcp skill pairs each of these two meeting tools on the Zoom MCP server with its own:

- If `search_meetings` fails with a missing scope, add `meeting:read:search`.
- If `get_meeting_assets` fails with a missing scope, add `meeting:read:assets`.

The two fixes are separate entries in the skill's troubleshooting advice. Its workflow of searching meetings and then retrieving their assets lists both scopes as prerequisites, so add both if you plan to run the calls in sequence.